A travel planner offers flight and hotel lookups. When a user asks about three cities, the code grabs only the first request in Claude's reply, and the other lookups never run.

Claude API tool use supports multiple tools and parallel calls, so a response can contain several `tool_use` blocks, each one a request to run a named tool. A manual loop should iterate over every such block in `response.content`, dispatch by name and collect one `tool_result` block per call. All results go back together in one user message. In the Python SDK, `run_tool` is the developer's own dispatcher:

```python
import json

tool_results = []
for block in response.content:
    if block.type == "tool_use":
        result = run_tool(block.name, block.input)
        tool_results.append({
            "type": "tool_result",
            "tool_use_id": block.id,
            "content": json.dumps(result),
        })

messages.append({"role": "assistant", "content": response.content})
messages.append({"role": "user", "content": tool_results})
```

Each `tool_use_id` identifies which lookup the result answers.